Rahul Sengottuvelu, Chief Technology Officer of Ramp, said in an Office Hours conversation with Boris Cherny, the creator of Claude Code at Anthropic, that Ramp had implemented agents in pretty much every part of its business. The engineering lifecycle was the main area. He listed coming up with ideas, finding bugs, getting notified of problems in logs and systems, writing code, reviewing it, and checking how deployed code does in production. Ramp had also looked at the work through the lens of security, he said, trying to find bugs and other issues.